**Turning several tau2-bench trials into averaged plots and a report**

Three plots and one HTML report are the outputs of the tau2-bench sweep: `sweep_tokens.png`, `sweep_cost.png`, `sweep_latency.png` and `sweep_report.html`, drawn with the encoding from `sweep.md` section 3. They are built from averages across trials, each of which is first saved as its own `sweep_results_<trial>.json`. Under the eval-audit-and-sweep skill from Anthropic's "Picking the Right Model" workshop, Claude puts the globbing, averaging and plotting in a separate script called `plot.py`.